**A catalog launch that stalls at almost zero traffic**

Before a spring sale, a furniture retailer generates thousands of product descriptions through the Claude API. Partway through, every call starts returning HTTP 429. The engineer cuts the workers from twenty to one, then to a single request every few minutes, and nothing changes.

Traffic is not the only trigger for this status. The Claude API also returns 429 when an organization reaches its usage tier's monthly spend cap. Two signs separate that case from an ordinary rate limit: the response has no `retry-after` header, and retries keep failing until access resumes. On the Messages API, the error body also has `error.details.error_code` set to `enforced_spend_limit_reached`.

Slowing down cannot help here. The engineer should pause the job, keep the list of unfinished products, and restart once the organization's access resumes.